Sealed Safety Data is the record that Enterprise Frontier Safeguards (EFS), Anthropic's beta Zero Data Retention offering for Claude's most capable models, writes to your bucket. It contains three things: prompts, responses, and model reasoning. All of it is encrypted in Anthropic's format. Owning the bucket doesn't make the contents accessible, because your team can't read Sealed Safety Data even though it sits in your own storage.